After relaunching a university department's website, a web developer has two worries: whether Google has picked up the new addresses, and whether the most visited entry pages load well. The Windsor.ai for Organic Traffic plugin for Claude has a slash command for each.

```
/index-check
```

This command uses Search Console URL inspection to check how Google indexes a list of URLs, and it also checks the state of the property's sitemaps. The developer's list would be the relaunched addresses.

```
/page-speed-check
```

This command gives Core Web Vitals and the performance score for the site's top organic landing pages, taken from PageSpeed Insights. Its scope is those top organic landing pages, the ones where visitors from unpaid search arrive.